**We have two MCP servers: a hosted ticketing one with a URL, and a process that runs on the developer's machine. Same integration for both with the Claude API?**

Probably not. For the hosted server, if you only want its tools, use the MCP connector (beta): list the server in the `mcp_servers` parameter of the Messages API, and no MCP (Model Context Protocol) client is needed on your side. The local process calls for the Anthropic SDK's client-side MCP helpers, where your code holds the connection and the helpers convert MCP types to Claude API types. Pick the helpers for the hosted server too if you need its prompts or resources, or if you want more control over the connection with the base SDK.